A backend developer inherits a Go agent and adds a line asking for the conversation to be summarized. The very next step of the loop returns an error, and no summary appears.

The place to look is the `ContextManagement` parameter. In the Anthropic Go SDK's tool runner, `CompactBeforeNextTurn()` schedules a compaction, which replaces the history with a summary under the `compact-2026-09-04` beta. The agent's previous author had already put a compaction edit, `compact_20260112`, in `ContextManagement`. While that edit is present, the scheduled compaction is not sent. The next `NextMessage()` call, or `NextStreaming()` on the streaming runner, returns an error, and the pending compaction is dropped.

To compact on demand, she takes the `compact_20260112` edit out of `ContextManagement`. Since the earlier request was dropped, she also has to call `CompactBeforeNextTurn()` again.